Web search, extended thinking, and Research stay usable in a Claude project even after its knowledge outgrows the context window. The same holds for Claude's other features, so a large knowledge base does not force a user to give any of them up. Such a project, on a Pro, Max, Ultra, Team, or Enterprise plan, runs on retrieval augmented generation (RAG), which is compatible with all of them.